**What `schema_enforcement_failed` means in the Claude Messages API**

Every successful response from the Claude Messages API carries a `stop_reason` field, which explains why generation ended. Most values describe ordinary situations: a finished answer, a tool call, a token limit. The value `schema_enforcement_failed` covers something rarer. Two features, structured outputs and strict tool use, ask Claude to produce output that follows a schema you supply. Occasionally the output fails to match that schema anyway, and on models later than Claude 5.5 the API can report the mismatch through this stop reason.

A response marked this way should be thrown away. If it contains tool calls, none of them should be executed.

The value is easy to miss because it does not look like a failure at the HTTP level. Errors are failed requests: they come back with a 4xx or 5xx status code and carry error details. Stop reasons sit in the body of a successful response, next to a message. A schema mismatch therefore arrives as a response with content in it, and code that watches only for failed requests will not see it.

Dispatch code can hide it as well. A common handler branches on known values such as `tool_use`, `max_tokens` and `refusal`, then regards everything else as a completed answer. Under that design, a `schema_enforcement_failed` response falls through to the default branch and is accepted as good output. An application that relies on structured outputs or strict tools needs a dedicated branch for the value, one that drops the response before anything downstream reads it or acts on its tool calls.